**I came across Tsukumo Labs' talk for Code with Claude. They make agents out of people's desktop activity, so I'm guessing the painful bit is working out which clicks across all those different apps belong together as one repeatable pattern. Have I got that right?**

Yes, that matches the company's account. According to the description of its Code with Claude session, Tsukumo Labs kept hitting one wall after six months of enterprise AI work in Japan. The company converts opt-in desktop traces into reviewed specs that run as Claude-powered agents, and the description names the hard part as "segmenting noisy, cross-app activity into stable patterns." In plain terms, the recorded activity is messy and spans several applications, and it has to be divided into patterns that hold steady.